Thirty-day retention or a pause: a platform chooses one of these for a customer's zero data retention (ZDR) requests before touching the customer's old mark, and only after its Anthropic account team has confirmed that the customer can be marked anew. Next, the platform removes the mark, creates a new one and checks the customer's status, a sequence that brings the customer's ZDR to an end. Until Anthropic approves the user profile on Claude Platform, the requests stay out of any workspace running Enterprise Frontier Safeguards (EFS).